**An LLM gateway upstream rejects `output_config.format` from Claude Code**

When the upstream behind an LLM gateway refuses the structured-output field `output_config.format` and its matching `anthropic-beta` value, Claude Code can drop just those two from its requests. `CLAUDE_CODE_DISABLE_EXPERIMENTAL_BETAS` turns off further pre-release capabilities, whereas the targeted option keeps those others enabled. That option is the environment variable `CLAUDE_CODE_DISABLE_STRUCTURED_OUTPUTS` with the value `1`, available from Claude Code v2.1.288.

```json
{
  "env": {
    "CLAUDE_CODE_DISABLE_STRUCTURED_OUTPUTS": "1"
  }
}
```